Fleets of agents that propose signals, implement them and score them are one process Anthropic describes as distinctive to quantitative and systematic investment firms. Papers replicated on internal data are the second. As for where such a firm should begin, Anthropic's answer is the research codebase, with Claude Code working inside it. This advice is given on the "Key implementations by strategy" page of the guide "The AI Investment Firm."